To catch lost reasoning early, a translation agency's team compares consecutive requests of its Claude Haiku 5.5 assistant and raises an alert whenever the system prompt differs. One alert costs an afternoon before someone realises the translator had simply pressed "start over".

The monitoring makes sense. Claude Haiku 5.5 has preserved thinking, where the Claude API checks each `thinking` block against the system prompt, tools and earlier messages, so the prompt is rendered once, stored and resent. Some differences are intended, though. The prompt is rendered again at three deliberate boundaries: a new conversation, a user-invoked reset, and a request after compaction that sends no thinking blocks.

Declare each boundary in the application's logs when it happens. A prompt diff that lines up with a logged boundary is expected, and one that appears anywhere else in a running conversation is an edit to investigate.